Session transcripts in `~/.claude/projects` record a user's Claude Code sessions and mention the projects involved. Running read-only git commands in those mentioned projects supplies local git history to compare against the transcripts. This cross-referencing of transcripts with git history is how the Receipts plugin for Claude Code builds its personal impact report.